To change which GitHub repositories a Claude Tag Bundle lets Claude write to or only read, an organization sends a POST request that replaces the Bundle's repository lists. The request names the Bundle by putting its identifier, a string beginning with `capp_`, in the `bundle_id` position of the path `/v1/organizations/claude_tag/bundles/{bundle_id}/repositories`. In the Claude API this beta operation is called Update Bundle Repositories.